Pricing for Claude models on Claude Platform is quoted per million tokens (MTok), with separate input and output rates. Claude Fable 5.2 costs $8 for input and $40 for output. Claude Opus 5.6 costs $4 and $20, and Claude Sonnet 5.6 costs $2 and $10. Claude Haiku 5.5 is listed from $0.10 for input and from $0.50 for output, and those two figures are starting prices.